**Q: Need a complete Java snippet: create a Claude Managed Agents session with one GitHub repo mounted. Agent, environment and vault already exist.**

With `agent`, `environment` and `vault` in hand, the Anthropic Java SDK call in the beta namespace looks like this:

```java
var session = client.beta().sessions().create(SessionCreateParams.builder()
    .agent(agent.id())
    .environmentId(environment.id())
    .asyncTools(BetaManagedAgentsSessionAsyncToolsEnabledParams.builder().build())
    .addVaultId(vault.id())
    .addResource(BetaManagedAgentsGitHubRepositoryResourceParams.builder()
        .url("https://github.com/org/repo")
        .mountPath("/workspace/repo")
        .authorizationToken("ghp_your_github_token")
        .build())
    .build());
```

The vault supplies the GitHub MCP credential, and `.addResource(...)` mounts the repository with its own GitHub token. Agents are persistent, so reuse the stored agent ID for each session and keep `agents().create` out of the request path. Import the repository class from `com.anthropic.models.beta.sessions`.